Progress updates are a Claude Platform feature, with a beta display setting on the Messages API, in which Claude writes brief notes between its tool calls. Each note reports what Claude just found and what it will do next. The audience is the person watching the agent work, and the notes are not Claude's reasoning. An app typically renders them as a status line, so a task with many steps does not appear to have stalled. Claude Opus 5.5 and Claude Fable 5.2 are among the models that support them.